**Setting up the Optibot Code Review plugin in Claude Code**

*Q: For Optibot setup in Claude Code, I can just tell Claude to sign me in or make a key, right?*

Right. Setup for the Optibot Code Review plugin is done by saying what you want in Claude Code, and the plugin's listing gives two phrases for it. Say "log in to optibot" to sign in; Optibot's interactive login uses OAuth. Say "create an optibot API key for CI" when you need a key for continuous integration (CI), the automated pipeline that runs on your code. Optibot's API keys are meant for headless environments, those with no interactive user, such as GitHub Actions.